**Troubleshooting: a prompt cache keep-alive request fails or costs too much**

This entry covers the Claude API. A keep-alive request replays the previous request with `max_tokens: 0` and no `stream`, to refresh the default 5-minute prompt cache between turns.

**The request is rejected, and the body uses beta features.** Compare the headers with the original call. A replay needs the original headers as well as the body, and fields gated behind a beta are rejected when the original `anthropic-beta` header is missing.

**The request is rejected, and the headers match.** Look for settings that cannot accompany `max_tokens: 0`:

- `thinking.type: "enabled"`
- structured outputs
- a forced tool choice

A workload that uses any of these should buy the 1-hour cache duration instead of sending keep-alives. The default adaptive thinking on Claude Fable 5.1 and Claude Fable 5.2 is not a cause, because it works with `max_tokens: 0`.

**Rejections happen only right after a compaction.** The replayed body probably came from compaction on demand. A `max_tokens: 0` request with the top-level `compaction` parameter is rejected, so exclude compaction requests from whatever the keep-alive job replays.

**The request succeeds but is billed as a cache write.** Timing is one thing to check. The 5-minute lifetime is counted from the start of the previous request, so a timer that begins when a long response finishes can fire too late. After expiry, the next request re-writes the cached prefix at the write price, whether or not it is a keep-alive. Send within 4 minutes of the previous request's start and repeat every 4 minutes, stopping when the next turn arrives or the session ends. Confirm also that the replay left every byte of the prefix unchanged.